**`model: opus`, `sonnet` or `haiku` in skills and commands**

`model: opus` in a skill or command names a model family without a version, as do the values `sonnet` and `haiku`.

```
model: opus
```

Claude Code 2.1.354, released December 21, 2026, changed how these values resolve on Amazon Bedrock, Google Cloud's Agent Platform and Microsoft Foundry. On those three providers, the skill or command uses the session's version of the family that it names.